**Code review: a Python Messages API call through an MCP tunnel**

The change calls a private Model Context Protocol (MCP) server through an MCP tunnel on Claude Platform (research preview). The draft passed `betas=["mcp-tunnels-2026-06-22"]` and set `mcp_server_name` to `"echo-server"` while the server's `name` was `"echo"`.

**Comment 1: wrong beta.** `mcp-tunnels-2026-06-22` is for the Tunnels API. A Messages API request reaches a tunneled server through the MCP connector, so it takes a connector beta such as `mcp-client-2025-11-20`. Treat the server like any other remote entry in `mcp_servers`, where nothing except `url` reflects the tunnel.

**Comment 2: mismatched names.** The toolset's `mcp_server_name` should equal the server's `name`.

Corrected call, using Claude Opus 5.6:

```python
client = anthropic.Anthropic()

response = client.beta.messages.create(
    model="claude-opus-5-6",
    max_tokens=1000,
    messages=[{"role": "user", "content": "Use the hello tool to greet tunnel."}],
    mcp_servers=[
        {
            "type": "url",
            "url": "https://echo.YOUR_TUNNEL_DOMAIN_HERE/mcp",
            "name": "echo",
        }
    ],
    tools=[{"type": "mcp_toolset", "mcp_server_name": "echo"}],
    betas=["mcp-client-2025-11-20"],
)
```

**Comment 3: upstream authentication.** This call carries no credential for the MCP server. If the server requires OAuth or a bearer token, add it through the connector's `authorization_token` option in `mcp_servers`. The tunnel delivers encrypted traffic without authenticating to the server, and configuring OAuth on each server is your organization's job.

**Comment 4: confirm the path.** `/mcp` is correct for FastMCP's `streamable-http` transport. The proxy does not rewrite paths, so a server listening at `/` or a custom path needs that path after the `<subdomain>.<your-tunnel-domain>` host.

**Comment 5: client credential.** Run this in the workspace where the tunnel was created. If the client uses a Workload Identity Federation token, `workspace:manage_tunnels` is not enough, and the token needs `workspace:inference` or `workspace:developer`.